**Must a developer choose between reasoning and tools?**

No such choice is required on the Claude API. A currency helper that makes one tool call can use thinking, and so can a reporting agent that makes several. The feature that pairs with tool use here is adaptive thinking. One obligation comes along with it: thinking blocks, the blocks containing Claude's reasoning, need to be passed back correctly. Anthropic's cookbook shows the pairing under "Use thinking with tools."